**What starts a Claude Code GitHub Actions run on a cloud provider**

A newly created issue comment, a newly created pull request review comment, or a newly opened issue can each start Anthropic's example Claude Code GitHub Actions workflows for cloud providers. The matching events are `issue_comment` (created), `pull_request_review_comment` (created) and `issues` (opened). The job runs only when its `if` condition finds a mention: in the comment body for the two comment events, and in the body or title for an issue. The mention is `@claude`, tested with expressions such as:

```yaml
contains(github.event.comment.body, '@claude')
```

In a public repository, such a comment from any user starts a run.